**A note to a new teammate about our Claude Managed Agents code**

Welcome aboard. Before you open the C# project, here is the mental model that will save you the most time.

An agent in Managed Agents is a stored object. We create it once, keep its ID, and point at that ID whenever we need it. Please don't create an agent each time a job arrives. The recommended practice is to keep agent and environment definitions as files under version control and sync them with `ant apply`. Where code has to do the creating, it belongs in a setup step that saves the resulting IDs.

You will still want to recognize the creation call. It takes a name, a system prompt, a tool list and a model, and the model is an object with an `ID` property:

```csharp
using Anthropic.Models.Beta.Agents;

var agent = await client.Beta.Agents.Create(new()
{
    Name = "Changelog Writer",
    Model = new BetaManagedAgentsModelConfigParams { ID = "claude-opus-5-6" },
    System = "You turn commit history into changelog entries.",
    Tools = [toolset], // a BetaManagedAgentsAgentToolset20260401Params built earlier
});
```

The value we care about afterwards is `agent.ID`. A session is started by naming that ID together with the ID of an existing environment:

```csharp
using Anthropic.Models.Beta.Sessions;

var session = await client.Beta.Sessions.Create(new()
{
    Agent = agent.ID,
    EnvironmentID = environment.ID,
});
```

Notice the spelling, since it trips people up: the property is `Agent` for one and `EnvironmentID` for the other.

Managed Agents is in beta, yet you won't find header code in our repository. Everything under `client.Beta` sends the beta header itself. The `using` lines track the resource names, which is why sessions use `Anthropic.Models.Beta.Sessions`, environments use `Anthropic.Models.Beta.Environments`, and vaults would use `Anthropic.Models.Beta.Vaults`.